**What the May 2024 terms update was about**

*Hi! I bought my Claude subscription through an app, and a friend told me the terms update in May 2024 had something to do with people like me. I'm not great with legal stuff. What did it cover?*

Your friend was right. The update to Anthropic's Consumer Terms of Service that took effect on May 1, 2024 addressed subscriptions purchased via an app. It clarified how those subscribers can pay for and manage a subscription to Anthropic's consumer services, with Claude Pro given as an example. That description was only Anthropic's high-level summary of the changes. For the exact wording, read the updated Consumer Terms of Service in full, which Anthropic encouraged users to do when it announced the update.